Hoping to fetch results in parallel, a developer at a museum network tries to decode the token that came back with the first batch of plugins and compute the tokens for batches three and four.

The Plugins API for Claude Enterprise organizations does not support that. Its list endpoints use an opaque cursor, a string that the client must never parse, modify or construct. The first request returns up to `limit` rows plus `next_page`. The client sends that value back unchanged as the `page` parameter and repeats until `next_page` is `null`.

In this Python sketch, `get_json` and `handle` are the developer's own helpers:

```python
params = {"limit": 100}
while True:
    body = get_json("/v1/organizations/plugins", params)
    handle(body)
    if body["next_page"] is None:
        break
    params["page"] = body["next_page"]
```

Each page supplies the cursor for the next one, so the requests run in sequence.